**Q: Login has been a headache all week in my Zoom App. `authorize()` doesn't work, I've hit a 400 when exchanging for a token, and REST calls sometimes come back 403. Where do I even start?**

Treat them as three separate problems, which is how the Zoom Apps SDK troubleshooting guide in the Zoom plugin (Anthropic's knowledge-work-plugins repository) lists them.

When `authorize()` doesn't work, the cause is the wrong OAuth flow. Use In-Client OAuth, which pairs `authorize()` with `onAuthorized`.

An HTTP 400 during the OAuth token exchange comes from a wrong redirect URI. The URI in the Zoom Marketplace and the one in your code must match exactly.

A 403 from the Zoom REST API means the token has expired. Implement token refresh using the `refresh_token`.